**I heard that listing in the official MCP Registry puts my whole server into the public domain. I don't want to lose my package's license!**

That overstates it. What you dedicate to the public domain, under CC0 1.0 Universal, is the metadata you submit about your Model Context Protocol (MCP) server, such as schema name and description, URLs and identifiers, plus other Registry Data, meaning information submitted to the Registry about servers and their developers. That material is intended to be public.

The dedication stops there. It applies only to Registry Data and does not reach packages in third-party registries that your listing points to.